# Audit checklist: implicit values that shifted in Claude Desktop v18.19841.1

Several changes in the Claude Desktop release of 2026-12-01 affected configurations that left a key, path or name unstated or indirect. Review each item.

- [ ] **MDM profiles containing only app-behavior keys.** A profile of this kind, for example one that sets just `disableWslSessions`, began overriding user values, and server values in third-party deployments, only for its own keys and for keys that could undo them. Look for leftover values such as an old proxy, since those started applying. Add any app-behavior key that you want enforced.

- [ ] **File paths in local MCP server configurations.** Servers that the app starts, including those from an administrator, and most desktop extensions were changed to start in a fixed folder. Write full paths for every file that a server's configuration names. The folders are:

  | Platform | Starting folder |
  |---|---|
  | Linux | home |
  | macOS | `/` |
  | Windows, MSIX install | `System32` |
  | Windows, other installs | Claude's program folder |

- [ ] **OpenTelemetry queries for Code sessions.** With no service name set, `service.name` went from `claude-code` to `claude-code-desktop`. SSH hosts and WSL often have no name set. Extend dashboards, alerts and filters that match the old value so that they match the new one as well.

- [ ] **Symbolic links in `allowedWorkspaceFolders` on SSH hosts.** A listed folder that is a symbolic link can stop working. If one does, find the place that the link leads to and list the project folders there.